A contractor on a language-practice chatbot receives a folder of saved Claude Fable 5.2 conversations from the client, thinking blocks included. She replays them from her own, unlinked account as regression tests. Every request succeeds, so she assumes the replay is faithful.

It isn't quite. Thinking blocks from Claude Fable 5.2 and Claude Mythos 5.2 are account-bound: they work only in the account that produced them or in an account linked to it. When some other account sends such a block, the API removes it before the model receives it and lets the request succeed. Her tests therefore ran without the earlier reasoning, and no error said so.

For the stored thinking blocks to reach the model, the replays have to be sent from the client's account that generated them, or from an account linked to that one.